**Q: A colleague mentioned Geekbot and I assumed it was purely a daily standup bot for Slack. Is that all it does?**

No, it covers more than that, and it isn't limited to Slack. Geekbot's listing in the Claude marketplace describes it as an assistant for both Slack and Microsoft Teams, aimed at remote and hybrid teams. Standups are one of the things it automates, alongside daily updates, team check-ins and status reports. The listing also says it handles any kind of poll or survey, and gives employee feedback, developer pulse and leadership trust surveys as examples of what teams can run with it.